The wait tool, which async tools in the Claude Messages API use and whose name is always `wait`, isn't exempt from the rule that tool calls get answers. A wait call needs a `tool_result` in the message directly after Claude's response, like each other call in that response, and all of those results go ahead of any other content. If one is missing or comes after other content, the API returns the 400 error `` `tool_use` ids were found without `tool_result` blocks immediately after ``. Check the last response first, since its wait call can be the unanswered one.